**My understanding is that `Ctrl+O` in Claude Code no longer gets you to focus view. Correct? If so, where did it go?**

Correct. Claude Code 2.1.110 changed `Ctrl+O` so that it toggles only between the normal transcript and the verbose transcript. Focus view was separated out and given its own new command, which toggles it independently of the keyboard shortcut:

```
/focus
```

From that version, then, `Ctrl+O` handles transcript detail and `/focus` handles focus view.